**`status: "running"` during a replay**

`status: "running"` on a `tool_result` block is used with async tools. When the SDK thread helper for Claude's message threads (beta) performs a replay, which means sending the full conversation in a new create request, it resends such a block as the application sent it. A later block for the same kind of call is treated the same way and also goes out as originally sent.